The audit-big-cartel-store skill belongs to BigCartel Sales & CRO Skills - Automations.app, a Claude marketplace plugin for Big Cartel shops. Given a shop URL, it audits the store for sales and conversion friction across five places: home, collection, product, cart and public checkout entry. Its output is a ranked, evidence-backed action list.